**Q: I do qualitative research, and we normally drop incomplete interviews. Did Anthropic's September 2026 report on checking Claude's work do the same?**

It kept them for the open-ended part. "How people check Claude's work", the Anthropic Education Report built on interviews with Claude Academy participants, analyzed open-ended accounts from all 129 transcripts, even though only 94 interviews were fully completed. The reason given was that partial interviews frequently contained a meaningful work story. The survey figures have a smaller base: they come only from participants who reached the survey, with n between 95 and 98 depending on the item. When you cite a number from the report, check whether it comes from the open-ended accounts or from a survey item, since the denominators differ.